**Transcript in the session viewer**

The transcript view of the Claude Managed Agents Console session viewer (open to Developers and Admins only) organizes a session by model request. It shows thinking, tool calls with their inputs and results, and streaming text. A **Filter events** box matches on ID, type, tool name or text, and pressing Enter steps between the matches. The transcript can be copied or downloaded as JSON, and an active filter restricts that export to the filtered events.